Recruiters looking for candidates can narrow a search by education, experience, skills, location and title while staying in a conversation with Claude. Candidate sourcing on those five criteria is a listed use of RocketReach, a connector in the Claude marketplace that also finds verified work emails, phone numbers and company data.